Before an analyst at an asset manager can adapt some downloaded prompt files for earnings previews, the firm's in-house lawyer, Priya, wants two answers. Under what terms are the files offered, and does the publisher promise anything about how they work?

The files come from the S&P Global plugin in Anthropic's anthropics/financial-services GitHub repository. That plugin is licensed under the Apache 2.0 License. On the second question, the license notice is direct: unless required by applicable law or agreed to in writing, the software is distributed on an "AS IS" basis, without warranties or conditions of any kind, either express or implied. The License itself holds the specific language on permissions and limitations, so Priya should read it there. The plugin's README also warns that generated outputs and data are not guaranteed to be correct and that LLM outputs should always be verified.